The troubleshooting draft on Elena's screen reads well for ordinary users, but her fellow support engineers need more depth, and she suspects customers could also use a separate setup guide. She wonders whether she has to start over for each version.

She produced the draft with the `/kb-article` skill from Anthropic's customer-support plugin, whose final step tells Claude to offer next steps after generating an article. There are four offers. Claude can check the knowledge base for a similar article. It can ask, "Should I adjust the technical depth for a different audience?" It can propose a companion article, such as a how-to to go with a troubleshooting guide. It can also ask, "Should I create an internal-only version with additional technical detail?" Elena's two needs match the last two offers: the companion how-to for customers and the internal-only version for her teammates.